**Question:** I assumed that pages fetched with web fetch come with citations automatically, but I'm not getting any. Is something broken?

**Answer:** Nothing is broken if you never configured them, because citations are disabled by default on this tool. The web fetch tool `web_fetch_20250910` in the Claude API beta Messages endpoint (`POST /v1/messages`) has an optional `citations` parameter, of type `BetaCitationsConfigParam`, that holds the citations configuration for fetched documents. A bare definition such as the one below omits that parameter, so the default applies and citations stay off:

```json
{"type": "web_fetch_20250910", "name": "web_fetch"}
```

To change the behavior, add the `citations` parameter to the tool definition.